**Taking a ticket from reading to validation in one conversation**

Developers who want to read a ticket, implement its fix and validate the result without moving between tools can do the whole job in a single Claude Code conversation. This workflow comes with a condition: Claude Code has to be connected to the issue tracker first. The link is an MCP connector, and setting it up is a one-time task, done through a `.mcp.json` configuration.